**Q: What goes in an interview invite from the hiring-screener skill?**

The hiring-screener skill in Anthropic's Small Business plugin keeps the invite short. Its aim is to get a time on the calendar, not to sell the job yet. It says that the candidate is moving forward, describes the interview (who, how long, in person or call), offers two or three specific times, and lists anything to bring, such as a license, references or tools. The skill's example:

```
Hi Marcus,

Thanks for applying for the commercial service tech role. I'd like to talk.

It's about 45 minutes with me at the shop on Vernon. Any of these work?
  Tue Jul 29, 8am
  Tue Jul 29, 2pm
  Thu Jul 31, 8am

Bring your 608 card if you have it handy.

Thanks, Ray
```